Claude for commerce supplies open-source designs and code for two agents built on Claude. The first is a shopping agent that customers talk to inside your app. The second is a merchant agent for whoever runs the store, which can mean the business's own operations staff or the sellers on its platform. Treat the blueprint as a reference implementation that you fork and adapt to your business. It is not a supported product, and it is not a hosted service.